**Capping monthly spend for a whole team at once in Claude Enterprise**

Giving each person on a team the same monthly cap doesn't require editing members one at a time. On a Claude Enterprise plan, an admin can put the team in a group and assign one per-user monthly amount that covers everyone in it. The exception is anyone who already has an individual spend limit, since that person stays governed by their own limit and not the group's. The feature is called a group spend limit.